The Intuit QuickBooks Plugin for Claude lists five tools whose names begin with `accounts_` and three whose names begin with `attachments_`. The account tools are `accounts_balances`, `accounts_create`, `accounts_get`, `accounts_search` and `accounts_update`. The attachment tools are `attachments_delete`, `attachments_search` and `attachments_upload`. All eight appear in the tool list of the plugin's claude.com listing.